If a key that used to read connector requests through Anthropic's Admin API suddenly can't, check whether someone disabled the Compliance API. Plugins and connectors are affected in the same way. Reads of all three are unavailable while the Compliance API is off and work again once it is back on. The scope subject to this rule is `read:compliance_org_data`.